`BAWS_ACCESS_KEY_ID` and `BAWS_SECRET_ACCESS_KEY` are the names that the Claude Customer Support Agent quickstart gives its AWS access key and secret key. On an AWS Amplify deployment they are entered under "Advanced settings" together with `ANTHROPIC_API_KEY`:

```
ANTHROPIC_API_KEY=your_anthropic_api_key
BAWS_ACCESS_KEY_ID=your_aws_access_key
BAWS_SECRET_ACCESS_KEY=your_aws_secret_key
```

The README explains the leading "B": it says AWS doesn't allow keys in Amplify to start with "AWS".